The `ctx` that the Anthropic Go SDK's tool runner passes to a tool is what the tool should start its OpenTelemetry spans from, so that they nest under the SDK's tool span. In all languages, two more checks apply when SDK spans don't sit under your spans or tool-created spans don't sit under the tool span. Call the SDK from within one of your own spans, and verify that the tracer provider (the object that creates spans) is set up correctly.